**Fund information and practice management insights in Claude**

Publicly approved information on funds and share classes, covering fund documents, distributions, holdings, net asset value (NAV), fees and performance, reaches Claude along with published market and investment insights through Franklin Templeton's connector. For portfolio intelligence and practice management insights, advisors have the Invesco for Advisors connector. Anthropic released both as new connectors in Claude for Financial Advisors.